A paralegal hit her weekly allowance in Claude Desktop with no warning. Her allowance was visible on the **Settings > Usage** page all along, yet nothing ever appeared above the message box. She reports it to Devon, who maintains the law firm's LLM gateway.

Devon inspects the gateway's reply to Claude Desktop's `GET /api/oauth/usage` request and finds that the weekly entry carries last month's reset time. The `resets_at` field is an ISO 8601 time, and without one in the future, the user sees the limit on the page but gets no notice about it. A missing value has the same effect as a past one.

He makes the gateway send the next reset:

```json
{"kind": "weekly_all", "percent": 78, "resets_at": "2027-01-11T00:00:00Z"}
```

In Claude Desktop 20.3155.0 or later, the notice for a weekly limit appears from 75%.